**`anthropic`, `httpx2` and `httpx-aiohttp` in the manifest**

`anthropic`, `httpx2` and `httpx-aiohttp` are the three dependency entries that an upgrade to the `anthropic` Python SDK 1.x touches. The `anthropic` requirement moves to 1.x, written in the pin style the project already uses, and the lockfile is regenerated. `httpx2>=2.0` is added only if the project's code imports `httpx2`. `httpx-aiohttp` is dropped.

```bash
pip uninstall httpx-aiohttp
```